Packaging the 64-bit edition of a webinar tool, Owen has a folder of Microsoft's C++ support libraries and is unsure where they belong. He also sees a subfolder among Zoom's files and doesn't know whether to ship it.

The Windows deployment guide for the Zoom Meeting SDK, found in the partner-built Zoom plugin of Anthropic's knowledge-work-plugins repository, gives two steps for x64, which it marks as the most common architecture. Remove the `bin/aomhost` directory first. Then copy the Microsoft Visual C++ (VC++) runtime DLLs, such as `msvcp140.dll`, `vcruntime140.dll` and `ucrtbase.dll`, to the same directory as the SDK DLLs.

Owen should not borrow the x86 layout here. A 32-bit release keeps `bin/aomhost` and receives the runtime DLLs in both `bin` and `bin/aomhost`, whereas his x64 package drops that directory.